# Worked Example: Applying the Claude for Financial Advisors CLA

This hypothetical applies the Individual Contributor License Agreement (CLA), v2.2, for Anthropic's Claude for Financial Advisors project. The project's README states that it is not accepting contributions, so the case only illustrates the terms.

Suppose a signer named Dana sends two messages through an issue tracking system managed for Anthropic to discuss and improve the "Work," the CLA's name for products Anthropic owns or manages.

**Message one** holds her own rewrite of a documentation page, offered deliberately for inclusion. It qualifies as a Contribution: original authorship, which may modify or add to existing work, intentionally submitted for inclusion in or documentation of an Anthropic product. The channel qualifies too, since "submitted" spans electronic, verbal, or written communication to Anthropic or its representatives, with mailing lists and source code control systems also named.

**Message two** is conspicuously marked "Not a Contribution," which excludes it from the meaning of "submitted."

For the rewrite, Section 5 has Dana represent that it is her original creation and that her submission gives complete details of any associated third-party license or other restriction she personally knows of, related patents and trademarks included. Submissions on behalf of others fall under section 7.

Under Section 2, Anthropic and recipients of its distributed software receive a copyright license to reproduce the rewrite, prepare derivative works of it, and publicly display, publicly perform, sublicense, and distribute both. That license is irrevocable, perpetual, worldwide, royalty-free, no-charge, and non-exclusive.

Suppose an entity later files a counterclaim alleging that the Work constitutes direct or contributory patent infringement. Section 3 treats cross-claims and counterclaims as patent litigation, so any patent licenses that entity was granted under the CLA for that Work end as of the filing date.